**My prompt audit found lots of junk. Is that my cost problem?**

*I reviewed the system prompt of our Claude agent and found plenty of dated instructions. Can I tell my team that this is why the API bill is high?*

Not yet. An audit, which is a review of the prompt for defects, tells you what is wrong with the text. Only measurement tells you what those defects cost. When you run an eval-driven search to reduce the cost of a Claude-powered app, avoid assuming that the prompt is where the money goes. In one measured case, a prompt looked like an obvious cost win on audit, and cleaning it saved nothing. Run the cleaned prompt on your eval and compare measured cost with the current configuration before promising savings.